A QA lead at a furniture retailer has testers clicking through the checkout by hand before each release. She wants her AI coding agent to set up those test sessions and record outcomes so she doesn't have to switch tools all day.

The testdino-manual-runs skill is meant for this work. It belongs to the TestDino plugin in the anthropics/claude-plugins-community GitHub repository, and it applies when someone wants to manage a manual test execution run in TestDino or update case-level results inside one. It covers listing runs, creating runs for a release, inspecting a run, assigning cases and marking case results.

She can phrase requests like the skill's own examples:

```text
list manual runs for a release
create a manual run for sprint MS-12
mark TC-156 as passed in RUN-12
```

`RUN-12` is a counter-style ID for a run, and `TC-156` is one for a test case.